Plugins, skills, and channel managers on a Slack channel have no blocking effect on removal in the Claude Tag API, which is in beta for Claude Enterprise organizations only. A channel that has any of them can still be removed. Removal is stopped by other things: Claude being on (for most organizations), the channel being a group direct message, certain owner-managed settings such as a restricted runner pool, or the API being unable to read the settings it must check.